The 3-statement-model skill, which Anthropic publishes in anthropics/financial-services, makes Assets = Liabilities + Equity for every period its primary Balance Sheet check. Claude is also told to confirm that the cash balance matches Cash Flow Statement ending cash, that working capital accounts tie to supporting schedules if applicable, and that debt balances tie to the debt schedule if applicable. All balance sheet items should carry appropriate signs, with assets positive and most liabilities positive.